**As an owner of our Claude Enterprise org, I think my own login and a colleague's were both exposed. No API key exists yet. What can I do from the browser?**

For your colleague, open the Members page in claude.ai organization settings at https://claude.ai/admin-settings and use **Sign out everywhere**. It ends the same sessions, trusted devices and OAuth tokens as the Admin API's beta sign-out endpoint, and it removes the same push-notification registrations. No Admin API key is involved.

Your own account takes a different route, because an owner can't apply that action to themselves. Sign out your own sessions from your account settings in claude.ai.